**I saw that Anthropic had something going on at Google Cloud Next. Was it a way to actually sit down with their people, and what did they plan to talk about?**

Yes. Anthropic invited people to meet with its AI experts at dedicated meeting spaces during Google Cloud Next. The invitation appeared on claude.com under the heading "Meet with us at Google Cloud Next," on a page titled "Google Cloud Next: Elevate Your Cloud With Claude."

For the subject of those meetings, Anthropic named two things it would showcase about Claude: how Claude can enhance a company's business intelligence, and how it can accelerate end-to-end customer experiences. Both were Anthropic's own description of what it intended to show at the event.